Uppercase proxy variables have no effect on the gRPC exporter that Claude Code uses for telemetry on macOS and Linux. Sending gRPC telemetry through a proxy that accepts `http://` connections therefore calls for two lowercase variables in addition. Copy each host in `NO_PROXY` into `no_proxy`, joined by commas, and leave out spaces, ports, and `*`. Put the proxy's `http://` URL in `https_proxy`, bearing in mind that the rest of Claude Code's requests will use that URL too.